A novelist wants to send notes to her assistant from her phone during walks, and she wants nobody else to reach it. She asks whether she has to add her own number to some list first.

She doesn't. In the iMessage channel plugin for Claude Code (`imessage@claude-plugins-official`), self-chat always bypasses the access gate, the check that decides which senders get through. Self-chat means texting yourself from any device signed into your Apple ID.

The default setup therefore already fits her: the `allowlist` policy with an empty list of allowed senders. The plugin's `/imessage:configure` skill has Claude ask, "Besides yourself, who should be able to text you through this?" and an answer of "Nobody, just me" ends the matter with nothing to change. With Full Disk Access granted, she simply texts herself.